A printed dynamic workflow in Claude Managed Agents (beta) is the agent's copy, not a record. When asked for the workflow it started a run with, the agent writes the text again from its own context. The copy can be tested against the run's `workflow_run.created` event, which lists the run's phases: the phase names should match. Because that event cuts names to 64 characters, a longer printed name is compared only as far as the event shows it.